The lawyer for a craft brewery plans to demand that a soda company drop a similar name. He wonders whether it matters that the soda company seems to have registrations of its own. According to the cease-desist skill in the ip-legal plugin of Anthropic's claude-for-legal repository, it does.

The skill holds that a counterparty with its own registered marks, patents or copyrights in adjacent classes is more likely to understand the posture, to counter-assert, and to file a declaratory-judgment action. For that reason, its required diligence before drafting a cease-and-desist letter calls for a quick USPTO TESS / TSDR search on the accused entity and its affiliates. The findings appear in the **IP portfolio** line of the in-chat diligence memo, or as "none found", and the lawyer reviews them before any letter is drafted.